**Q: My understanding was that MCP's infra automation is only about initial setup, like creating the repo and adding people. Correct?**

That's too narrow. The Model Context Protocol (MCP) Infrastructure Working Group has a success criterion that automation supports access changes, ownership transfers, and cleanup as well as initial setup. Changing someone's access later, handing a resource to a new owner, and clearing things away are all meant to be covered.

The same criterion allows for work that isn't automated: steps that still need manual action are documented. It fits the group's maintenance scope, which includes ownership changes and removal of unused resources. Changes to an existing setup or its ownership should still be agreed with its owners.